**Q: I found a solicitation that fits us well, but it's due in four days and we'd have to register on the portal first. My gut says skip it. Am I being too cautious?**

Your gut matches the opportunity filter used by the grant-rfp-writer skill in Anthropic's Small Business plugin. Under deadline feasibility, the fifth of its six checks, "a good fit due in four days with a portal registration requirement is a no." Good fit does not rescue it. The sixth check, incumbent presence, can also rule out an appealing posting: a recompete, where existing work is bid again, is usually a no when the incumbent is a happy one. The wording differs between the two. The deadline case is a flat no, while the incumbent case is "usually" a no.